A caller who reads an organization's invites through the Claude API can shape the result in two ways: by choosing which invites appear and by choosing which page of them to fetch. Filtering is done with `email`, `roles[]` and `statuses[]`. Paging is done with `limit`, `after_id` and `before_id`. Together these make up the six optional query parameters of `GET /v1/organizations/invites`, the List Invites endpoint.